**I'm building a general-purpose assistant on Claude Managed Agents. Since users could ask anything, I should enable web search and fetch just in case, correct?**

The opposite applies. For a general-purpose or open-ended job, leave `web_fetch` and `web_search` off. Set `enabled: true` on them only when the job, as described, needs the web.

In TypeScript, turn them off in the `configs` array of the `agent_toolset_20260401` entry that you pass in `tools` to `client.beta.agents.create`:

```typescript
{
  type: "agent_toolset_20260401",
  default_config: { enabled: true, permission_policy: { type: "auto" } },
  configs: [
    { name: "web_fetch", enabled: false },
    { name: "web_search", enabled: false },
  ],
}
```

If you are writing the agent for someone else, tell them how to switch web access on: change `enabled` to true for the tool they need.